A team has a database-migration agent on Claude Managed Agents that handles routine steps well but sometimes faces a hard planning choice. Their workaround is to stop the run, paste the situation into a stronger model, and feed the answer back by hand.

Managed Agents supports this pattern through an advisor. An advisor is a model that the session's primary thread can consult in the middle of a turn for strategic guidance. It has to be at least as capable as the agent's own model, so a weaker model can't fill the role.

To configure it, the team adds a `{"type": "advisor"}` entry to the agent's multiagent roster and names the `model` to consult in that entry. The migration agent's primary thread can then ask for guidance mid-turn, without anyone copying text between tools.